**ZDR contacts by platform**

ZDR (zero data retention, here the Legacy ZDR arrangement) is obtained by contacting Anthropic, and the contact differs by platform.

* **Claude API:** the Anthropic sales team.
* **Claude Platform on AWS:** the customer's Anthropic account representative.
* **Claude Models on Google Cloud (Anthropic managed):** also the customer's Anthropic account representative.

Claude in Microsoft Foundry has its own Legacy ZDR guidance, which also states where ZDR is enabled on that platform.